Which fields to fill in on a permission change in the Python Agent SDK depends on the operation. Adding, replacing or removing rules calls for a list of `PermissionRuleValue` objects in `rules`, with `"allow"`, `"deny"` or `"ask"` in `behavior`. Switching the permission mode calls for a `PermissionMode` value in `mode`. Adding or removing directories calls for a list of strings in `directories`. These fields belong to `PermissionUpdate`, and any that are left unset are `None`.

```python
PermissionUpdate(
    type="addRules",
    rules=[PermissionRuleValue(tool_name="Bash")],
    behavior="ask",
)
PermissionUpdate(type="setMode", mode="plan")
PermissionUpdate(type="addDirectories", directories=["/path/to/dir"])
```